An error response from the service reaches users of the `anthropic` Ruby gem as a class selected by its HTTP status. Eight subclasses are available: `BadRequestError`, `AuthenticationError`, `PermissionDeniedError`, `NotFoundError`, `ConflictError`, `UnprocessableEntityError`, `RateLimitError` and `InternalServerError`, with the parent class used when none fits. The exception exposes the `url`, `status`, `headers` and `body`, plus `type`, parsed from `error.type` in the body. The parent is `APIStatusError`, and the selection is made by `APIStatusError.for`.